**Q: After our gateway returns a custom `400`, I see Claude Code send the identical request again, and sometimes a third, slightly shorter one. Is that a bug?**

It's intended. If Claude Code doesn't recognize the error body of your LLM gateway's `400` or `422`, and the request carried `thinking` or `redacted_thinking` blocks from earlier turns, it can retry twice:

1. It sends the same body again, in case the error was transient.
2. It sends the same body without those blocks, but only if the first retry drew another `400` or `422` that it doesn't recognize.

The second retry tests whether your gateway rewrote the upstream provider's error body for a rejected thinking signature, which would hide that rejection from Claude Code.